**Worked example: connecting a Git host and an OAuth-protected MCP server**

A team runs a self-hosted Claude Managed Agents server. Its agents need code from the team's GitLab host and tools from an MCP server that an OAuth authorization server protects.

The first repository URL returns a `400`, with a message that the URL must be on `github.com`. The team's `git.allowed_hostnames` list already names one other host, but not the GitLab host. The server uses the same wording for any unlisted host, so the fix is to add the missing hostname.

The next obstacle is the repository's location. It lives in a GitLab subgroup, and a repository URL can have only one owner and one repository name. The team moves the repository to a path of that shape and supplies the new URL, since the server refuses redirects. They also confirm that the work needs neither SSH nor Git LFS, which the server doesn't support. Their host accepts the token as the password of HTTP Basic authentication under the username `x-access-token`, as required.

For the MCP server, the team tries to create a vault credential of type `wag`, which is used for workload authorization grants. The server doesn't accept it, because `agent_identity.wag.authorization_servers` is missing. That file-only list names the authorization servers to ask for an agent's access token, and without it, calls under a stored `wag` credential fail too. The team adds an entry with `issuer` and `urls`, completes the agent identity settings, and lists the MCP host in `mcp.allowed_hostnames`.

Their authorization server needs a registered client, so the entry also gets a `client_id`. They supply no client secret: the key that signs agent identity tokens is what authenticates the client.